**First day with Claude in Rust. Once I have a client, how do I ask it something and print what comes back?**

Three steps do it in Anthropic's beta Rust SDK. Build the request with `MessageCreateParams::new`, which takes the model, the messages and `max_tokens`. Send it with `client.messages().create(&params).await?`. Then call `message.text()` for the reply's text.

```rust
use anthropic::Client;
use anthropic::types::messages::{MessageCreateParams, MessageParam};

#[tokio::main]
async fn main() -> anthropic::Result<()> {
    let client = Client::from_env()?;
    let params = MessageCreateParams::new(
        "claude-opus-5-6",
        [MessageParam::user("Name three uses for baking soda.")],
        16000, // max_tokens
    );
    let message = client.messages().create(&params).await?;
    println!("{}", message.text());
    Ok(())
}
```

The function is async because the SDK has only an async interface, and returning `anthropic::Result<()>` lets `?` pass errors upward. Both request types are imported from `anthropic::types::messages`.